**Q: My guess is that the Zoom plugin's example router throws an error when a prompt mixes conflicting intents. Correct?**

No. Conflicting signals produce warnings, not a hard failure. In the example `zoom-general` router of the Zoom plugin in Anthropic's knowledge-work-plugins repository, `validateDecision` returns a list of warning strings. It warns when meeting embed, custom meeting UI or custom video intent is detected but the chosen primary skill does not match that intent.

Two further warnings cover mixed requests. When custom meeting UI and custom video intent both appear, the text is "meeting UI intent and custom video intent both detected; prefer Meeting SDK Component View unless the user explicitly wants a non-meeting session". When REST intent appears with meeting embed or custom video intent, it is "mixed SDK + REST intent; keep SDK as primary and use REST only for resource workflows".